**Org admin here, so why won't my key work on tunnel calls?**

*My Admin API key has worked for the other org chores I've scripted. What makes MCP tunnels different?*

Admin API keys aren't accepted by any MCP tunnels endpoint on Claude Platform. The Tunnels API, part of the MCP tunnels research preview, expects an access token obtained through Workload Identity Federation (WIF), and that token has to carry the `workspace:manage_tunnels` scope. Pass the WIF-exchanged token as a bearer credential:

```
Authorization: Bearer <token>
```

The rule covers every tunnels operation, including listing tunnels and registering certificates, so switch the whole script to WIF. This token is specific to Claude Platform; tunnels in Claude Enterprise have their own tunnel credentials.